Tomasz is a freelance translator who keeps glossaries and drafts in folders on his own computer. Each Monday he opens Claude Code by hand and asks it to tidy those files, and some weeks he forgets. He wants the chore to run on a timetable, but the material lives only on his hard drive.

Desktop scheduled tasks in Claude Code are the fit. They are local scheduled tasks: they run on his machine and have access to local files, which is what his folders require.

A cloud scheduled task (formerly a routine, now in research preview) is built differently. It packages a prompt, one or more repositories and a set of connectors, and it executes on Anthropic-managed cloud infrastructure or an organization's self-hosted environment. Because Tomasz's work depends on files on his computer, he picks a Desktop scheduled task.